**`/code-review` defaults changed in Claude Code 2.1.352**

The `/code-review` command in Claude Code was changed in version 2.1.352 to look for missed bugs and to hide minor findings. The change applies in `claude -p` and in VS Code, when the model is Opus 5.5 or Fable and the effort level is below max. Findings that are hidden this way can be shown with `--include-nits` or `--include-pre-existing`.

```
/code-review --include-nits
/code-review --include-pre-existing
```